After a merger, the meal-kit support bot that Anil maintains now belongs to the parent company's Claude Console organization. His scripts all refer to an `ant` CLI sign-in named `support`, and he would rather keep that name than rewrite them. Signing in again brings no change on its own, because a profile, the CLI's saved sign-in, keeps its organization and workspace for later sign-ins.

Both IDs are writable keys of `ant profile set`. He edits them, then signs in again:

```bash
ant profile set organization_id "$NEW_ORG_ID" --profile support
ant profile set workspace_id wrkspc_01... --profile support
ant auth login --profile support
```

The final line is required. Credentials issued before the `workspace_id` edit are not rebound, and only the new sign-in mints a token for the new workspace. Signing in under a new profile is the alternative route.